# How to get and use a Zoom Server-to-Server OAuth token

These steps follow the authentication-flows guide in the rest-api skill of the partner-built Zoom plugin, found in Anthropic's knowledge-work-plugins GitHub repository. Server-to-Server OAuth is the Zoom flow in which an app obtains an access token with its own credentials.

**1. Create the app.** Open the Zoom App Marketplace at marketplace.zoom.us, choose Develop, then Build App, and select Server-to-Server OAuth.

**2. Record three values.** Note the Account ID, the Client ID and the Client Secret.

**3. Add scopes.** Add the scopes (permissions) that the app requires, for example `meeting:write:admin` and `user:read:admin`.

**4. Request a token.** Send a form-encoded POST with the grant type `account_credentials`. The Client ID and Client Secret travel base64-encoded in a Basic `Authorization` header, and the Account ID goes in the body.

```bash
curl -X POST "https://zoom.us/oauth/token" \
  -H "Authorization: Basic $(echo -n 'CLIENT_ID:CLIENT_SECRET' | base64)" \
  -H "Content-Type: application/x-www-form-urlencoded" \
  -d "grant_type=account_credentials&account_id=ACCOUNT_ID"
```

**5. Read the reply.** The example response in the guide is JSON with five fields. `expires_in` is 3600 seconds, and `scope` is a space-separated list.

```json
{
  "access_token": "eyJhbGciOiJIUzI1NiJ9...",
  "token_type": "bearer",
  "expires_in": 3600,
  "scope": "meeting:read meeting:write user:read",
  "api_url": "https://api.zoom.us"
}
```

**6. Call the API.** The guide's `ZoomS2SAuth` token manager class sends each call to `https://api.zoom.us/v2` followed by the path, with the header `Authorization: Bearer <token>`. The scheme changes between the two requests: Basic for obtaining the token, Bearer for using it. In the Node.js usage example, the three values from step 2 come from the environment variables `ZOOM_ACCOUNT_ID`, `ZOOM_CLIENT_ID` and `ZOOM_CLIENT_SECRET`.